**Q: I set `API_TIMEOUT_MS=0` to disable all timeouts in Claude Code, and I still got "Request timed out". Bug?**

A value of `0` disables less than you expect. It turns off the request timeout only. Two other limits stay on: the first-byte deadline, which is how long a streaming request may wait for its first response byte, and the body idle timeout, which ends a request when no data arrives. A streaming request still runs under whichever of these apply to your connection.

A non-streaming attempt also keeps its 300-second limit in a local session and can still end with `Request timed out`. If every request fails this way on a version before v2.1.305, update Claude Code or set a positive value.